"Read one failure honestly" is the fourth first check in the On-Call Kit's example test-failures triage reference, a fictional worked example in Anthropic's anthropics/oncall-kit repository. It says to pull the full log of one representative failure from the log store and not rely on the summary line alone. The stated reason is that infrastructure failures, such as OOM (out of memory), timeouts and image pulls, constantly masquerade as test failures.